Keeping evidence that an end user once had credentials registered rules out one of the two retirement operations in Claude Managed Agents (beta). After a hard delete of a vault (a user's collection of credentials) or of a single credential, no record remains to look at. The operation that preserves an audit trail is archive, called with `POST /v1/vaults/{id}/archive` for a vault or `POST /v1/vaults/{id}/credentials/{cred_id}/archive` for one credential. Delete fits only when losing the record is acceptable.